**Questions and answers: a math request that names no code and no curriculum**

These answers describe the instructions in the `k12-lesson-plan-creation` skill from anthropics/k12-teacher-skills when the Learning Commons Knowledge Graph is connected and a teacher supplies only a grade and a topic.

*How is the standard found?*
The skill opens with a keyword search:

```
find_standard_statement(keywords=["<word or phrase>", "<word or phrase>", …], academicSubject="<subject>")
```

*Must every keyword match?*
No. The `keywords` parameter takes a list, and one entry appearing in a standard's description is enough. The best match is then chosen from the `standards` array. Its `code` can start a follow-up code search, and searching on the parent prefix pulls in the whole family.

*How long can the search continue?*
The limit is 3 calls to `find_standard_statement` in total. Standards from the wrong grade band or course count as a miss, and the remaining attempts should try other keywords, such as the course name, the era or the standard family, instead of falling back early.

*What follows three misses?*
Searching stops. The lesson proceeds on the best-matching standard from training knowledge for that grade and topic, and the plan receives the partial-coverage footer.

*Can the lesson mention Illustrative Mathematics (IM)?*
Not for a teacher who has not confirmed using it. IM-specific terminology must stay out of both the lesson and the chat, matching the Copyright guardrail in SKILL.md. The working notes are checked for "Illustrative Mathematics," "IM," MLR names (MLR 1–8), "Compare and Connect," "Stronger and Clearer Each Time" and IM lesson or activity titles, and any that remain are removed.